`from_session_thread_id` and `from_agent_name` identify the sender on an `agent.thread_message_received` event, the delivery event for agent-to-agent messages in Claude Managed Agents (beta, Claude API). `from_session_thread_id` is a string holding the public `sthr_` ID of the thread that sent the message. `from_agent_name` is optional (string or null) and gives the name of the callable agent the message came from. It is absent when the message was received from the primary agent.